When the same plugin looks complete in Claude Code but partial in claude.ai chat or in Cowork, the cause is per-surface component support. Chat conversations (web, desktop app, mobile apps), Cowork tasks in the desktop app, and Claude Code (terminal, IDE extensions, the desktop Code tab) all accept one plugin folder, yet they don't load the same parts of it. A missing piece means the surface treats that component as "Ignored" and skips it. Outright rejection of the entire plugin means it contains a component that "Can't be installed" on that surface.